Five accounts make up stockholders' equity in one balance sheet template published by Anthropic: common stock, additional paid-in capital, retained earnings (accumulated deficit), accumulated other comprehensive income (loss) and treasury stock, in that order. After their total, the last line of the template is total liabilities and stockholders' equity. The template is the balance sheet reference format of the `financial-statements` skill, located in the finance plugin of the knowledge-work-plugins GitHub repository.